A backend developer at a fitness coaching startup gets a message from the web team: every attempt to open the embedded Zoom session is rejected with a 401. He needs to know whether the problem is likely on his side. The Zoom plugin in Anthropic's knowledge-work-plugins repository has a fast decision tree in its Meeting SDK Web Component View preflight runbook, and one line matches:

```
401/signature errors -> backend signature claims/time skew/app credentials mismatch.
```

The Meeting SDK signature/JWT is generated by the backend, so his service is the place to start. He has three things to check: the claims inside the backend signature, time skew (clocks that disagree), and a mismatch in the app credentials, which the runbook lists as the Meeting SDK app's Client ID and Secret.